**Two free wins in sequence: prompt caching, then progressive disclosure**

Cost work on the Claude API starts with levers that lower spend without lowering output quality. Prompt caching comes first and stays on permanently. Input-token reduction follows it.

Caching changes need evidence from usage figures. Where no usage history exists, the evidence comes from a cache probe, a scratch script that sends a representative request twice with the same bytes. Its pass condition is narrow. When the second response shows `cache_read_input_tokens` at zero, the repeat drew nothing from the cache, and the script signals failure with a non-zero exit code. Delivering the probe together with the caching diff puts the measurement in the hands of the developer who owns the project, who can run it on the old code and again on the new. Those runs bill real tokens and may trigger the project's tools, which calls for a scratch environment if the tools mutate state.

The next lever is organized around progressive disclosure. The request carries what the task requires, and the model retrieves anything else when it needs it. Images illustrate the first half: vision inputs cost roughly one token per 28×28 pixel patch, so they can be downscaled to the resolution that the task needs. Tool search with `defer_loading` on rarely used tools illustrates the second half, because definitions load only when needed.

These techniques come with skip conditions. Tool search is overhead below roughly 10K tokens of schemas, and moving a reference document behind a tool should be skipped when most calls read most of it.

The two levers interact. Removing content from `system` or `tools` alters prompt assembly, and cache hits should be re-verified from usage after every such change.